**Q: Does a trailing space or newline at the end of a prefill matter? I build the string from a template and it sometimes leaves one.**

It does matter. A prefill is the `assistant` text that you place last in `messages` for Claude to continue. On Claude 4.5 and earlier models, the Messages API returns a 400 error if that text ends with whitespace. Strip it before sending, for example in Python:

```python
prefill = "The answer is ( ".rstrip()
last_message = {"role": "assistant", "content": prefill}
```

When a 400 comes back, read the error's `message`, which says what caused it. Trimming helps only on those older models, and only while they aren't retired on your platform. All other models reject any prefill with a 400 error.